**We're a Microsoft Entra ID shop with a few services on Google Cloud. Could those identities be used to reach the Claude API, so we aren't passing a permanent key around?**

Yes, through Workload Identity Federation, which launched on May 4, 2026. It let workloads authenticate to the Claude API with short-lived OIDC tokens in place of long-lived static API keys, and the tokens came from the developer's own identity provider.

Both of yours were named at launch. The list was AWS IAM, Google Cloud, GitHub Actions, Kubernetes, Microsoft Entra ID, Okta, SPIFFE, and more. Setup meant configuring issuers and federation rules in the Claude Console, after which the SDK exchanged and refreshed tokens automatically.